**Q: We push a big nightly job through Claude's Batch API. What do we lose if that workspace moves to EFS, and is there a way around it?**

Support for the Batch API under Enterprise Frontier Safeguards (EFS, in beta) is partial. Some organizations can't use it at all in an EFS workspace, so check yours first.

Where batches do run, two limits apply. They aren't eligible for Zero Data Retention (ZDR), because Anthropic keeps a batch's prompts and responses outside your bucket for up to 29 days. Your team also can't review batch requests, since a batch has no Transcript, which is the readable copy of a prompt and response.

The alternative is the same in both situations: send each request individually through the Messages API.